Testing and evaluating a Claude application become far simpler when every exact step is known to the developer, and such an application also runs more predictably and reliably. These benefits belong to the workflow pattern, where the calls to Claude are laid out in advance. The comparison is with agents, in which Claude formulates its own plan from a set of tools.